Every morning a freelance web developer retypes the same explanation into Claude Code: how to build the project, where the folders are, which coding conventions the client prefers.

A root CLAUDE.md file removes that chore. It is a markdown file at the project root, kept in a shared repository and/or saved locally for personal preferences specific to the project. Claude Code loads it at session start, reads it once and caches it for the session. When the conversation is compacted, the cache is cleared and the file is re-read, so it isn't lost in long sessions.

Anthropic's June 18, 2026 guidance says it suits build commands, directory layout, monorepo structure, coding conventions and team norms. The drawback is a high context cost: every line costs tokens whether it is relevant or not.